You can supply agents yourself for the multi-agent programs that an agent writes in Claude Managed Agents (beta). A workflow program is able to define agents on its own, and those are called inline agents. The ones that you provide are predefined agents, and they go in a list within the `workflows` setting. Its name is `PredefinedAgents` in C# and Go (inside `Workflows`), `predefinedAgents` in Java and PHP, and `predefined_agents` otherwise.